**Stepping through a stargazing app in developer tools**

Before any server exists, a hobbyist building a stargazing planner wants to set breakpoints in her browser and watch Claude's replies fill the "tonight's sky" card. She needs to know what to change in the client and which key to give it.

The Anthropic TypeScript SDK disables web browsers by default to avoid exposing API credentials. One client option enables them:

```typescript
const client = new Anthropic({ dangerouslyAllowBrowser: true });
```

For development or debugging on her own computer, the key should be a Developer API key scoped to one workspace that holds no production data. She sets a short expiration when she creates it.

Some organization and workspace settings, such as zero data retention (ZDR), still block browser requests with a 401 error. Once other people can open the planner, its Claude API calls should come from her back end, because visitors can copy a credential from page code.